**Briefing: what to inspect in a misbehaving Zoom Video SDK React Native app**

A reviewer asked to look at a faulty app can borrow four sets of checks from the React Native troubleshooting guide in the video-sdk skill of the Zoom plugin, a Claude plugin kept in the anthropics/knowledge-work-plugins repository.

Versions come up twice. For platform build or runtime issues, the guide says to verify that React Native and the package are at compatible versions. For a session join that fails, it says to validate the join config fields and their naming, and it flags a mismatch by version between these two spellings:

```
userName
username
```

A reviewer should therefore confirm which spelling the installed version expects.

Package changes call for follow-up work on the native side. After such a change, pods and Gradle dependencies should be reinstalled. The guide also lists validating the native bridge files and the linked binaries among its platform checks.

Listener handling is the place to look when event callbacks seem inconsistent. Three questions cover the guide's advice. Are listeners registered ahead of the join wherever that is possible? Do several screens hold duplicate listeners, which the guide says to avoid? Is there a cleanup or unsubscribe step on unmount?

Unexpected errors from helper methods have their own short list. The reviewer confirms that each helper call meets its in-session preconditions and re-checks the permission state on the mobile OS. The guide further recommends mapping and logging error enums so that the failures can be diagnosed.